**Timeline: OpusClip's revenue team and Claude Code**

OpusClip is an AI video clipping platform. Franz-Josef Schrepf is its Head of Enterprise Revenue and Partnerships. The sequence below follows the company's Claude Code case study.

**By September 2025.** Schrepf had specified a go-to-market software stack that would have cost six figures and taken months to roll out.

**October.** He started experimenting with Claude Code.

**Building the workflows.** Each new use case began with unstructured data such as screenshots, CSVs and text files. Once the output was validated, the process became a Claude Code skill in a shared GitHub repo. The move from Claude Opus 4.5 to 4.6 brought a larger context window, so several call transcripts and data exports fit in one session.

**Weekly use.** Schrepf reported that Claude feeds back the top 10 decisions he needs to make that week, flags topics for his 1-on-1s and surfaces cross-functional updates. "Suddenly the dots between sales, product, marketing, and CS connected themselves," he said, with CS meaning customer success.

**The plan at the time of the case study.** The team turned toward proactive agents, which work continuously instead of waiting to be invoked. Schrepf's summary was: "We've already validated the workflows. Now we want them running continuously." One agent the team was building toward handles triage of inbound campaign replies. It would sort replies by classifying their intent, and it would draft responses in the voice of each AE, or account executive.